The `system` parameter of a Claude Message Batch request accepts a list of text blocks, and that list is where a large shared document goes for prompt caching. The document's block is marked `"cache_control": {"type": "ephemeral"}`. Each request in the batch then reuses the identical `system` value and differs in the question it asks. In the Anthropic Python SDK:

```python
shared_system = [
    {"type": "text", "text": "You are a literary analyst."},
    {"type": "text", "text": large_document_text, "cache_control": {"type": "ephemeral"}}
]

request = Request(
    custom_id="analysis-0",
    params=MessageCreateParamsNonStreaming(
        model="claude-opus-5-6",
        max_tokens=16000,
        system=shared_system,
        messages=[{"role": "user", "content": question}]
    )
)
```